**The agency-wide guidance disappeared for one division**

A tenant administrator wrote guidance telling Claude to use the agency's preferred date format. The owner of the budget organization then added a line about rounding figures, and now budget staff get rounding but not the date format.

This is how **Organization instructions** works in Claude for Government. The setting, under Claude behavior on the **Config** page, holds instructions Claude follows for everyone in the organization in every product. Instructions set at the organization level replace the tenant's instructions for that organization rather than adding to them. To keep both, the budget owner copies the tenant's date guidance into the organization-level text alongside the rounding line. The change takes effect from each member's next message. The instructions guide Claude's responses and are not an enforced restriction.